Two price lists can apply to one Claude API call. If `claude-fable-5-2` has started streaming output and then declines, that mid-stream decline is charged at normal rates. When `claude-opus-4-8` then picks up the request, its work is charged at Claude Opus 4.8's own rates, and the API reprices the cache automatically. This is how billing works for the beta server-side `fallbacks` parameter. Declines that occur before any output are covered by separate rules on how refusals are billed.